**Narrowing memory stores by when they were created**

To see only the memory stores created from a certain moment onward, or only those created up to a certain moment, filter the Claude API's beta List Memory Stores request (`GET /v1/memory_stores`) by creation time. The earliest moment goes in the query parameter `created_at[gte]`, and the latest goes in `created_at[lte]`. Neither is required, both are date-time strings, and neither excludes its boundary. For example, a store created at `2026-03-15T10:00:00Z` passes a `created_at[lte]` filter set to that same timestamp.